A smart-home hub turns spoken commands into device actions, and its developer wants as little deliberation as possible before the lights change. The hub uses Claude Haiku 5.5, where thinking is on by default and counts toward `max_tokens`, so that limit needs room for it.

There are two ways to get less thinking: lower the effort level in `output_config.effort`, or send `thinking: {"type": "disabled"}`. Claude Haiku 5.5 accepts the second only at `high` effort or below, as in this Messages API request:

```json
{
  "model": "claude-haiku-5-5",
  "max_tokens": 4096,
  "messages": [{"role": "user", "content": "Dim the kitchen lights"}],
  "thinking": {"type": "disabled"},
  "output_config": {"effort": "low"}
}
```

If a feature such as planning a week of heating schedules runs at `xhigh` or `max`, the same `disabled` setting returns a 400 error. Those requests need adaptive thinking: leave out `thinking` or send `thinking: {"type": "adaptive"}`.